**Q: I've been starting Claude Managed Agents sessions in Go with just the agent ID string. What's the way to tie a session to one exact version of the agent?**

Swap the `OfString` variant for the typed one. The `Agent` field of `anthropic.BetaSessionNewParams` is a union, and `OfBetaManagedAgentsAgent` accepts both an ID and a version. With `agent` and `environment` already created, the beta call looks like this:

```go
session, err := client.Beta.Sessions.New(ctx, anthropic.BetaSessionNewParams{
    Agent: anthropic.BetaSessionNewParamsAgentUnion{
        OfBetaManagedAgentsAgent: &anthropic.BetaManagedAgentsAgentParams{
            ID:      agent.ID,
            Version: anthropic.Int(agent.Version),
        },
    },
    EnvironmentID: environment.ID,
})
```

Wrap the version number in `anthropic.Int`. Check your SDK release too: Go SDK 2.16.0 and earlier spell that field `OfBetaManagedAgentsAgents`, with a trailing "s".